**Claude Tag sessions and managed settings**

Claude Tag sessions run in cloud environments, yet they don't receive server-managed settings, the centrally held policy that Claude Code normally fetches. A Claude Tag session in a self-hosted environment does still read one managed source, which is the managed settings file in the runner image. The place to configure Claude Tag itself is the Claude Tag admin settings.